Omar, a computer science student, has a week of Claude Code conversations that he struggles to tell apart. He wants to label new ones as he starts them, fix the one he has open, and tidy up the older ones.

Claude Code lets him name a session at each of those moments. When starting a new one, he passes `-n`:

```bash
claude -n auth-refactor
```

For the conversation already open, he uses `/rename`, and the name also appears on the prompt bar:

```text
/rename auth-refactor
```

Older conversations can be renamed in the session picker, the interactive list that opens with `/resume` inside a session or `claude --resume` with no arguments. There he highlights a session and presses `Ctrl+R`. Afterward, `claude --resume auth-refactor` or `/resume auth-refactor` brings the named session back.